**True or false: five claims about accessing Claude in late 2025**

**"The move to the Claude brand forced developers to update their API code."** False. When Anthropic unified its developer offerings under the Claude brand on September 16, 2025, the API endpoints, headers, environment variables and SDKs all stayed as they were. Existing integrations needed no changes.

**"console.anthropic.com stopped serving the Console on the day of the rebrand."** False. Anthropic Console became Claude Console at platform.claude.com, and both URLs were to work until January 12, 2026, after which the old one would redirect automatically. The same rebrand turned Anthropic Docs (docs.anthropic.com) into Claude Docs (docs.claude.com) and Anthropic Help Center (support.anthropic.com) into Claude Help Center (support.claude.com).

**"Global endpoint pricing changed what Claude API customers paid."** False. It was introduced on September 29, 2025 for Amazon Bedrock and Vertex AI, and Claude API pricing was unaffected.

**"Claude in Microsoft Foundry launched with both prompt cache durations."** True. At its November 18, 2025 launch, Azure customers got 5-minute and 1-hour prompt caching as part of the full Messages API, together with extended thinking, PDF support, the Files API, Agent Skills and tool use. Billing ran through Azure, and authentication used OAuth.

**"After November 21, 2025, search result content blocks on Amazon Bedrock needed a beta header."** False. On that date they became available on Bedrock with no beta header required.